SEP-1024, titled "MCP Client Security Requirements for Local Server Installation," is a Standards Track proposal for the Model Context Protocol (MCP). It was created on 2025-07-22 and has reached Final status. Its reference implementation entry reads "N/A," so the proposal names no reference implementation of the consent dialog that it requires from MCP clients offering one-click local server setup. As a Final proposal, it is kept as a historical record of the accepted design, and the current MCP specification holds the authoritative requirements.